**Q: Can I make a Workload Identity Federation token last a week? Our batch job on the Claude API runs for days.**

No, 24 hours is the ceiling. The `token_lifetime_seconds` field in Workload Identity Federation (WIF) takes an integer from `60` (1 minute) to `86400` (24 hours). If you don't set it, the value is `3600`, which is one hour.

A week is 604800 seconds, well past the upper bound. Anthropic rejects a value outside the range at request time, and the same happens at the low end with something like `30`. A job that runs for several days will therefore outlast any single token and needs more than one token exchange over its run.